**Q: A colleague told me the monday.com integration in Claude can actually update boards and assign tasks, and isn't limited to viewing them. True?**

Your colleague is right. In its January 26, 2026 announcement of interactive connectors, Anthropic said the monday.com connector lets you "Manage your work, run projects, update boards, smartly assign tasks, and visualize progress with insights." Updating boards and assigning tasks are both on that list, next to managing work, running projects and visualizing progress. An interactive connector is a tool that appears right in the Claude conversation through MCP Apps, an extension to the Model Context Protocol, so these monday.com actions are done directly in Claude.